**Q: I'm new to `computer_toolset_20260801` in the Claude Messages API. If I want different settings for individual actions such as zooming or waiting, where do those go, and what do I call each entry?**

They go in the `ComputerToolsetConfigs` object, the per-member configuration for `computer_toolset_20260801`. A member is one of the tools inside the toolset, such as `zoom`, `wait`, `type` or `triple_click`. The object has one optional field per member tool, and each field is keyed by the member name, which is the same name that the member's `tool_use` blocks carry. A zoom call has `name: "zoom"`, so its configuration sits under the key `zoom`. Types such as `ComputerZoomConfig` and `ComputerWaitConfig` hold the config overrides for `zoom` and `wait`.